**`CLAUDE_CODE_SUBAGENT_MODEL_FORCE` with `CLAUDE_CODE_SUBAGENT_MODEL`**

`CLAUDE_CODE_SUBAGENT_MODEL_FORCE`, set to `1`, applies the model named in `CLAUDE_CODE_SUBAGENT_MODEL` to every Claude Code subagent, teammate, and workflow agent. It requires Claude Code v2.1.257 or later. This settings file selects Haiku through its `env` block:

```json
{
  "env": {
    "CLAUDE_CODE_SUBAGENT_MODEL": "haiku",
    "CLAUDE_CODE_SUBAGENT_MODEL_FORCE": "1"
  }
}
```

Run `/tasks` while a subagent is active, and its row shows the model in use. Forks, and skills that run in a subagent with `model: inherit`, stay on their parent conversation's model.